A developer is building a desktop front end on top of Claude Code's SDK. Her settings screen has an effort dropdown, and she wants to show it only for models that can use it, without hardcoding a list of what each model supports.

Claude Code 2.1.49 added three fields to SDK model info so that consumers can discover model capabilities:

```
supportsEffort
supportedEffortLevels
supportsAdaptiveThinking
```

Her app is such a consumer, so it can read these fields from the model info. She checks `supportsEffort` to decide whether the dropdown appears and fills its options from `supportedEffortLevels`. She consults `supportsAdaptiveThinking` to learn whether a model supports adaptive thinking. All three fields became part of SDK model info in version 2.1.49.